Claude Code works with Agent Skills, though its selection differs from that of the Claude API and claude.ai. Custom Skills, the ones you build yourself, are supported. Anthropic's pre-built document Skills for PowerPoint, Excel, Word and PDF are not available in Claude Code. One Skill that does ship with it is the open-source Claude API skill, which comes bundled.